A language tutor has a 21-word line for a promo clip and no idea how many seconds of video it needs. The QuickDesign skill (quickdesign plugin, anthropics/claude-plugins-community) gives Claude an algorithm for each Seedance 2.0 segment. Claude counts the words in the segment's script and then computes:

```
raw = words / 2
tight = ceil(raw)
```

The divisor reflects about 2 words per second as a natural pace; the skill notes that 2.5 words per second is faster but still natural. The tutor's 21 words give 10.5, which rounds up to an 11-second duration.

Two checks follow. If `tight < 4`, the value is bumped to 4, the Seedance lower bound. If `tight > 15`, the segment does not fit and must be split into two segments at a sentence boundary. Otherwise `tight` is the duration.